**How to put a number on input tokens before a Claude API request runs**

The right measuring method depends on what the request contains.

**1. Text of unknown length from users: count it.** Place the token-counting endpoint in front of the model call as an ingestion gate, a check that every payload passes before it is sent. Count first. Then truncate an oversize payload, summarize it, or route it to the Files API.

**2. Images and PDFs: estimate from the dimensions.** Vision input is tokenized by pixel area, roughly one token for every 28×28 patch, so width times height divided by 784 gives an approximate count. More pixels cost more even when they show nothing new. If the estimate is higher than the task justifies, downscale before sending. At 1280×720, a safe default, an image is capped near 1,200 tokens. Confirm the current formula in the Vision docs.

**3. Tool schemas: compare their size with roughly 10K tokens.** Beyond that point, tool search with `defer_loading` set on rarely-used tools starts to pay, because definitions load only when needed. Connecting MCP servers reaches the threshold quickly. Below it, leave things alone: the search step is overhead.

**4. Requests that include server tools: use a minimal real call.** The token-counting endpoint rejects server tools, a limit that surfaces when measuring a tool search setup. Send the request with `max_tokens: 1` and read the billed input from its usage meters:

```
input_tokens
cache_creation_input_tokens
cache_read_input_tokens
```

That request is tiny, but it is a paid model call. In a cost-optimization workflow run on someone's behalf, it needs the same approval as any other spending step.